`mcpResourceToContent` and `mcpResourceToFile` are TypeScript's pair of resource converters among the Anthropic SDK's client-side MCP helpers. Both take a Model Context Protocol (MCP) resource. The first returns a Claude API content block, and the second a file object for upload. Other SDK languages have the same pair under their own names:

| SDK | Content block | File object |
| --- | --- | --- |
| C# | `BetaMcp.ResourceToContent` | `BetaMcp.ResourceToFile` |
| Go | `mcp.ResourceToBlock` | `mcp.ResourceToFile` |
| Java | `BetaMcp.mcpResourceContents` | `BetaMcp.mcpResourceFiles` |
| PHP | `BetaMcp::resourceToContent` | `BetaMcp::resourceToFile` |
| Ruby | `Anthropic::Mcp.resource_to_contents` | `Anthropic::Mcp.resource_to_files` |